**Getting the healthcare skills in one step after adding the marketplace**

To obtain skills such as `prior-auth`, `icd10-cm` and `fhir-developer`, a user first registers the marketplace they come from and then installs the plugin that holds them. The marketplace is added with:

```
/plugin marketplace add anthropics/healthcare
```

The install follows with:

```
/plugin install healthcare@healthcare
```

What these two commands set up is Claude for Healthcare, which Anthropic provides as-is for evaluation against test or sandbox systems and has not validated for clinical use.